**We added a cheap helper model next to our strong Claude lead, expecting the bill to drop. Why would that not work?**

Your setup adds cheap tokens on top of expensive ones. In multi-model Claude setups, cheap tokens pay off by substitution, where the cheap model does the work in place of the strong one. They never pay off by addition, where a helper runs alongside a strong lead. The reason is that the lead has to consume whatever the helper produces, and it pays roughly an order of magnitude in its own tokens to do so. For the low price to help you, the cheaper model has to take over the work itself.